The Admin API for Claude Models on Google Cloud (Anthropic managed) spans six groups of callable endpoints. Workspaces support create, get, list, update and archive. External keys serve customer-managed encryption keys (CMEK). Usage data comes from the beta Usage and Cost Analytics API or from the legacy `/v1/organizations/usage_report/messages`. The telemetry destinations API sends OpenTelemetry traces to your observability platform. The Rate Limits API contributes its read endpoints, `GET /v1/organizations/rate_limits` and `GET /v1/organizations/workspaces/{workspace_id}/rate_limits`.